**Q: I assumed a public repo would be the easiest thing to sync as our Claude organization's plugin marketplace, but my gitlab.com project just gives "Failed to create marketplace. Try again." Why?**

Check the project's visibility, because public repos aren't supported as organization plugin marketplaces on Claude Team and Enterprise plans. On github.com and gitlab.com, the synced repository must be private or internal, and adding a public gitlab.com project fails with the message you saw. Use a private or internal project.

The repository can be hosted in four places: github.com, GitHub Enterprise Server, gitlab.com or a self-managed GitLab instance. Any GitLab host, gitlab.com included, also needs a GitLab configuration in Organization settings > Git providers.